Driving to a regional meeting, Henrik, a sales manager, realizes the budget spreadsheet needs updating. He would normally dictate a reminder to himself and do the work that evening.

Claude's voice mode, the spoken conversation feature, accepts tasks: Henrik can ask Claude to make or update documents, presentations, and spreadsheets, and keep talking while it works. Whether he can do so depends on plan and platform. Giving Claude tasks by voice is available on Pro, Max, Ultra, and Team plans, and it works on Claude Mobile, Claude Desktop, the web, and CarPlay. On his Team plan with CarPlay, Henrik is covered. A colleague on a Free or Enterprise plan would not have the capability, and neither would anyone using Claude for Apple Watch.